**Q: The scheduled reviewer from the Claude Cookbook prints `cost_usd` on each run. That's what I get billed, right? I wanted to use it to set my budgets.**

It works for setting budgets, but it isn't your bill. The `cost_usd` figure in the summary line is a client-side estimate, not billing data; the Claude Agent SDK's "Track cost and usage" guide covers the difference. To size the caps in the Python script `scheduled_review.py`, watch the figure across a few cycles and pick ceilings that fit. One reading to discount: after a session crash, a `REVIEW-RUN-INCOMPLETE` line can show `cost_usd=0.0000`, which means the cost is unknown, not zero.